Rosa coordinates volunteers at a food bank. She has built a workspace of schedules and instructions in Claude and wants her colleagues to use it, but she isn't sure her account allows that.

The relevant feature is project visibility and sharing in Claude, and three conditions decide whether she can use it. First, it is available to users on Team or Enterprise plans. Second, public projects and project sharing need to be enabled for her organization, and admins can turn either one off. Third, the kind of project matters: these features apply to classic projects. The new version of projects, which is in beta, is private to the user who creates it and can't be shared. If Rosa built her workspace in the new version, her colleagues cannot be given access to it.